After a month of hiring, an engineering manager notices that candidates who handed in flawless coding homework struggle to explain it in person. She wonders whether resumes or phone screens would serve her better.

Anthropic's case study on micro1, a recruiting company that conducts technical interviews with Claude, described problems with all three traditional methods. Take-home tests provide little real insight into a candidate's abilities, it said, because up to 85% of candidates use AI to complete the exercises. Resumes alone cannot determine whether someone is eligible for an interview. Manual screening calls consume countless recruiter hours. The case study added that this time-intensive process often fails to identify the best candidates, since qualified applicants get overlooked when recruiters lack the bandwidth to evaluate everyone properly. micro1's response was to reimagine the technical assessment process around AI-powered interviewing.